A bike-rental chatbot already turns its tools on and off mid-chat using the beta header `mid-conversation-tool-changes-2026-07-01`. The team now wants to give Claude a brand-new `report_damage` tool by writing out its full schema during the chat, and asks whether the same header is enough.

It isn't. On the Claude API, the header for a mid-conversation tool change follows from how the change is made, and both methods use blocks inside a `role: "system"` message:

- Naming a tool that is already declared in `tools`, in a `tool_addition` block to offer it or a `tool_removal` block to withdraw it, works with either `inline-tools-2026-09-15` or `mid-conversation-tool-changes-2026-07-01`.
- Defining a tool inside a `tool_addition` block requires `inline-tools-2026-09-15`.

Since `inline-tools-2026-09-15` covers both methods, the team can send that one. Both are beta headers, and support for each depends on the platform, so the team should confirm theirs accepts it.